Deleting a customer-managed key (CMEK) is irreversible. The CMEK is the key in your own key management service that Anthropic uses to encrypt the data of a Claude Platform workspace, offered through Enterprise Frontier Safeguards (beta) or Enterprise Data Controls. Deletion differs from revoking or disabling the key, which you fix by re-enabling it or by restoring Anthropic's access to it. After a deletion there is no way to undo the action.